**I assumed SpecSheriff's hooks only fire after a tool has run, as a kind of after-the-fact check. Is that the whole picture?**

Only one of the three works that way. The SpecSheriff plugin for spec-anchored development, listed in the Claude marketplace, includes three hooks, and each runs at a different moment. `PostToolUse` is the one you have in mind, running after a tool call. `PreToolUse` runs before a tool call, and `SessionStart` runs when a session starts. SpecSheriff's hooks therefore cover the start of a session and both sides of a tool call, not just the moment after it.